# Questions from operators of Claude Code self-hosted runners

These answers cover wrapper scripts and hooks in self-hosted environments, a public beta on Team and Enterprise plans in which your own runner process executes Claude Code cloud sessions.

**Why does `ready_idle_sessions` never leave `0`?**
Check whether the wrapper rebuilds the environment of the child, the Claude Code process it starts. The runner sets `CLAUDE_RUNNER_REPORT_READY_IDLE` to `1` so the child reports that a session has loaded with nothing to run, and the metric stays at `0` if the wrapper drops the variable. Both runner and child need v2.1.337 or later.

**Why does a failed session show only an exit code?**
That happens when stderr is redirected away from the runner. Sessions still run, but the explanation is lost. With stderr attached, a non-zero exit of the wrapper or child makes the runner post the last stderr lines to the session and print them in its log. The session's user sees those lines, so never print secrets there, and take out `set -x` before deploying.

**Why can't my `spawn-runner` hook see the Slack thread?**
It doesn't receive the `CLAUDE_CODE_REMOTE_SLACK_*` variables. Read them in the wrapper, in the `command` hook, or in what the session runs, including shell commands, git hooks, and Claude Code hooks.

**Do runner-provided values really need quotes?**
Yes, every argument and every variable, in wrappers and `command` hooks alike. Some carry characters that a shell acts on: JSON, full sentences, a permission rule like `Bash(npm run test *)`, or the `?` and `&` of a Slack thread link.

```bash
THREAD="${CLAUDE_CODE_REMOTE_SLACK_THREAD_URL:-}"
exec "$CLAUDE_RUNNER_CLAUDE_BIN" "$@"
```